An HTTP 400 response to a request that deletes a Claude Tag Bundle Domain can carry one of three method-specific codes in `error.details.error_code`. They are `domain_read_only` (the Bundle Domain is read-only), `bundle_on_call` and `bundle_attachment_not_supported`. Apart from the general HTTP errors that any method can return, these are the 400-status codes of the Claude API's beta Delete Bundle Domain method.